A weekly review of AWS CloudTrail turns up a column of refused role requests from Anthropic. The reviewer looks after the Amazon S3 bucket for a commercial laundry's delivery-notes assistant and needs a rule for sorting them.

Two values settle it: the external ID and the source identity, which names the kind of work. With customer-owned storage in Enterprise Frontier Safeguards (in beta), **Test setup** and Anthropic's daily check of the bucket send requests in which one of these is missing or wrong. The IAM roles must refuse such requests, so those entries are expected and need no fix.

An entry deserves attention when the refused request has the customer's external ID and a source identity that the role accepts. That refusal isn't expected, and it might mean an AWS organization policy is blocking Anthropic.